**I assumed that resending the message history restores everything after a pause, code execution files included. True?**

The history alone doesn't keep the files. When the Claude API pauses a long-running server tool turn with the `pause_turn` stop reason, the response may include a `container` field, as it does with the code execution tool. That container's ID has to be sent back in the continuation request.

A continuation that omits the ID runs in a new container, and the files from earlier in the turn are lost. So a complete continuation carries three things: the paused response as-is in `messages`, the same tools as before, and the container ID whenever the response included a `container`.